The discussion topics list in the charter of the MCP Security Interest Group sets out the group's current discussion agenda. MCP is the Model Context Protocol. The list is not exhaustive, so a security subject that is absent from it has not thereby been ruled out. It is also expected to change over time as the group identifies new areas of interest.